Hana maintains three Claude Code plugins in one marketplace, and all three need the same command file. To avoid keeping three copies, she declares `./../shared.md` in each `plugin.json`. Claude Code drops the path in every plugin:

```text
commands path escapes plugin directory: ./../shared.md
```

A component path that points outside the plugin as written is rejected. The supported way to share files among plugins in the same marketplace is a symlink placed inside the plugin directory, following the marketplace symlink rules. Hana creates the link inside each plugin and declares a `./` relative path to it.

The rules are a real condition. Claude Code v2.1.257 and later checks where a declared symlink leads, and it rejects one that leaves the plugin unless those rules allow it. In that case the message also says where the path resolves.